Bugs and slow development are the risks that Anthropic's Engineering plugin links to problems inside the code itself. The examples it names are magic numbers, logic that is duplicated, and abstractions that are poor. In the plugin's `tech-debt` skill, which classifies technical debt into six types, these problems are grouped under the label code debt. The skill is defined in `engineering/skills/tech-debt/SKILL.md` in anthropics/knowledge-work-plugins.